**Got a sample RAG prompt for Claude I can copy?**

Here is the one from Claude Academy's course on Claude with Google Cloud's Vertex AI. RAG (retrieval-augmented generation) means retrieving a relevant chunk of your document and giving it to Claude together with the question.

```
Answer the user's question about the financial document.

<user_question>
How many bugs did engineers fix this year?
</user_question>

<report>
## Section 2: Software Engineering
This division dedicated significant effort to studying various infection vectors in our distributed systems
</report>
```

An instruction line opens the prompt, the question sits in `<user_question>` tags, and the retrieved chunk sits in `<report>` tags. The chunk appears with both its heading, "## Section 2: Software Engineering", and its body text.